At a science fair booth, a teacher wants visitors to watch Claude's answer appear on a monitor as it is written. The current Python script shows nothing until the complete reply has come back.

Streaming in the Anthropic Python SDK does this in a few lines:

```python
import anthropic

client = anthropic.Anthropic()

with client.messages.stream(
    model="claude-opus-5-6",
    messages=[{"role": "user", "content": "Hello"}],
    max_tokens=256,
) as stream:
    for text in stream.text_stream:
        print(text, end="", flush=True)
```

`client.messages.stream()` is opened in a `with` block, and looping over `stream.text_stream` yields the reply's text piece by piece. Printing with `end=""` avoids a line break after each piece, and `flush=True` pushes it to the screen right away. The teacher replaces `"Hello"` with the visitor's question and writes no code for the underlying server-sent events.